**Q: Must I construct a brand-new `Anthropic(...)` client every time I want a different conversation ID on my OpenTelemetry traces? That feels clumsy.**

There is no need to call the constructor again. In the Anthropic Python SDK, `conversation_id` is a key of the `open_telemetry` option, and `with_options()` returns a copy of the client, so you can set the key for a single request:

```python
message = client.with_options(
    open_telemetry={**client.open_telemetry, "conversation_id": "conv_42"}
).messages.create(
    model="claude-opus-5-6",
    max_tokens=1024,
    messages=[{"role": "user", "content": "Hello, Claude"}],
)
```

Only the copy carries `conv_42`. Keep the `**client.open_telemetry` part: `with_options()` replaces the entire option, so leaving it out would discard the client's other OpenTelemetry settings for that call.